**Question:** We have a product with a remote MCP server, and we wrote skills for using it well. What's the right way to get all of it into Claude's directory? I'm worried users will end up with every tool showing twice.

**Answer:** Make two submissions to Anthropic's directory in the developer portal at claude.ai/directory/manage. First submit the server as an MCP connector, using its URL. Then submit the plugin bundle, the plugin folder from your GitHub repository whose skills teach Claude how to use the server. To avoid duplicates, point the bundle's MCP server configuration at the same URL as the connector. People who have both will then see one set of tools rather than two. Submitting both from the same organization also lets you pair the listings.